# How to Share a Claude Artifact by Link

A new Claude artifact is visible only to you, whether it came from a chat, a template or Claude Code, and whichever plan you're on. These steps open it to others. Use Claude on the web or Claude Desktop, because sharing settings can't be changed in Claude for iOS or Claude for Android. Home screen widgets (beta) can't be shared.

1. Open the artifact and click "Share."
2. On a Team or Enterprise plan, add people from your organization and pick an access level for each. Enterprise users can add groups too.
3. Below the list of people, open the menu that shows who can open the artifact, such as "Only you," and choose who else can.
4. Copy the link and send it.

The choices in step 3 vary by plan.

**Free:** "Only people invited" or "Anyone with the link," for docs, slides and sheets. The menu reads "Only you" until you share.

**Pro, Max and Ultra:** the same two choices, with "Only you" shown until you share. To let in particular people, invite them by email (beta).

**Team and Enterprise:** "Only people invited," "Anyone at [your organization's name]," or "Anyone with the link." You see "Only you" while nobody has been added. "Anyone with the link" works only when the External sharing setting is on or an Owner has allowed that artifact individually, so ask an Owner or Primary Owner if it's grayed out. In an organization with a HIPAA-ready configuration, they can't turn it on.